One tunnel stack maps to one tunnel in Claude Platform's MCP tunnels (research preview). The stack is the pair of containers running in your network, namely Anthropic's routing proxy and Cloudflare's cloudflared connector, and it does not serve several tunnels at once. It is not confined to a single machine, though: the same stack can be replicated across hosts for availability.